**`IZoomVideoSDKRawDataPipeDelegate` and the Linux renderer examples**

`IZoomVideoSDKRawDataPipeDelegate` is the interface that each example renderer implements in the Zoom plugin's Video SDK Linux guide, part of Anthropic's knowledge-work-plugins repository. A renderer overrides two methods: one receives a raw YUV420 frame, the other receives a raw data status change. Among the rendering options the guide lists are Qt, labelled recommended for cross-platform; GTK with Cairo; and SDL2, labelled lightweight.

```cpp
void onRawDataFrameReceived(YUVRawDataI420* data) override
void onRawDataStatusChanged(RawDataStatus status) override
```